**Choosing between web search and web fetch on Claude Platform**

The Claude API offers two tools that bring web content to Claude, and they answer different needs. The deciding question is whether the address of the content is already known.

*When the address is unknown, use the web search tool.* It lets Claude search the web and cite the results it finds. A request such as "What were the quantum computing breakthroughs of 2025?" names a topic and no page, so Claude has to look for material before it can answer. The citations show the reader which results the answer draws on.

*When the address is known, use the web fetch tool.* It retrieves and reads the content at specific URLs and adds that live web content to Claude's context, meaning the material Claude works from when it writes a response. A request such as "Summarize the page at this link" already identifies its target, so the job is reading and no search is needed.

| Developer's need | Tool |
|---|---|
| Find pages about a topic | Web search |
| Give an answer with cited search results | Web search |
| Read one particular page | Web fetch |
| Put the live content of a given URL into context | Web fetch |

Both are server tools: the API runs them, and the application does not send back a `tool_result` for their calls. The basic versions have the type names `web_search_20250305` and `web_fetch_20250910`.

The difference also shows in domain filters, set with `allowed_domains` or `blocked_domains`. Web search supports an entry with a subpath, such as `example.com/blog`. Web fetch matches on the domain only, so an entry containing a path never matches a fetch URL.